**Q: Which plans get Claude Code Projects, and where's the button?**

Projects, the Claude Code feature where Claude coordinates related tasks as parallel threads, is in public beta on five plans: Pro, Max, Ultra, Team, and Enterprise.

Look for the **Projects** item in the sidebar at claude.ai/code, or open the desktop app and check its Code tab. When the item isn't visible in either place, try the **More** menu or the tabs in **Your library**. One group has a different route: people with Enterprise Standard or Chat seats don't have the Code tab, so they select **Projects** in the sidebar at claude.ai.